**Q: What does Claude's DCF skill in Anthropic's finance repo say about documenting a valuation model?**

The dcf-model skill, part of the model-builder plugin in Anthropic's anthropics/financial-services GitHub repository, builds discounted cash flow (DCF) models in Excel for equity valuation. It lists four documentation best practices. First, document all assumptions and explain the reasoning behind key inputs. Second, cite data sources by noting where each data point came from. Third, explain the methodology, describing any approach that is non-standard. Fourth, flag uncertainties by highlighting the areas where visibility is limited. Together they cover why an input was chosen, where it came from, how the model departs from usual practice, and which parts are least certain.